**Q: PreToolUse hook on Bash in Claude Code. Where's the command text, and what do I print if nothing's wrong?**

The command that is about to run arrives in the hook's JSON input, in the `tool_input.command` field. A secret-redacting hook written with `jq` reads and tests it like this:

```bash
jq 'if (.tool_input.command // "" | test("sk_live_\\w+")) then {
  hookSpecificOutput: {
    hookEventName: "PreToolUse",
    permissionDecision: "ask",
    permissionDecisionReason: "Replaced a live key with a placeholder",
    updatedInput: (.tool_input | .command |= gsub("sk_live_\\w+"; "REDACTED"))
  }
} else empty end'
```

The expression `.tool_input.command // ""` falls back to an empty string, and `test` checks the result against the regex `sk_live_\w+`. When the command holds no such key, the `else empty` branch applies and the script outputs nothing at all. It prints a decision only for commands that match.